Jun needs to get a secret that is shown only once into a file on a proxy VM without it appearing on screen. Claude Code's self-hosted Agent Proxy (public beta) uses a key script, saved as `/usr/local/sbin/save-agent-proxy-key`, owned by root at mode 755:

```bash
#!/bin/bash
set -eu
KEY_FILE=/etc/agent-proxy/agent-proxy-key
[ -t 0 ] || { echo 'Run this in a terminal' >&2; exit 1; }
[ -f "$KEY_FILE" ] && [ -w "$KEY_FILE" ] || { echo "Can't write $KEY_FILE" >&2; exit 1; }
read -rs -p 'Agent proxy key: ' KEY
echo
[ -n "$KEY" ] || { echo 'No key entered' >&2; exit 1; }
printf '%s' "$KEY" > "$KEY_FILE"
echo Saved
```

He checks `sudo -l` first. It should list `use_pty`; if not, he adds `Defaults use_pty` with `visudo`. If it lists `log_input`, `log_ttyin` or `LOG_INPUT`, `sudo` can record the key, so he signs in as root without `sudo` and replaces `sudo -u agent-proxy` with `runuser --pty -u agent-proxy --`. Otherwise, in his own terminal:

```bash
sudo -u agent-proxy bash /usr/local/sbin/save-agent-proxy-key
```

Jun waits for `Agent proxy key:` before issuing the key. After he enters it, the script prints `Saved`.